**Q: earnings-reviewer in anthropics/financial-services: inputs, outputs, trigger?**

`earnings-reviewer` is a Claude Managed Agent template in the repository's equity-research vertical. It goes from an earnings call and filings to a model update, and then to a draft note. The trigger is its steering event, the message sent to the session, which carries a ticker and a period:

```
Process earnings: <ticker> <period>
```

Its three leaf workers (subagents called by the orchestrator) are transcript-reader, model-updater and note-writer. Only note-writer has the `Write` tool; transcript-reader and model-updater do not. The note is a draft, and the repository says every output is staged for human sign-off.